**Q: What's inside the "cost per task" in Anthropic's tau2-bench retail figures? Everything?**

Not everything. The number prices two sets of tokens at list prices: the agent's and the simulated user's. The judge's tokens are left out. The measurements ran the retail domain's 114 tasks on the public tau2-bench harness against the Claude API. Claude Haiku 4.5 played the simulated user, and Claude Sonnet 5 served as the natural-language judge. List prices per million input and output tokens were $5 and $25 USD for Claude Opus 5 and $2 and $10 USD for Claude Sonnet 5, with cache reads and writes at their published rates. Both are earlier models, and the runs date from September 2026, so the figures don't describe Claude Opus 5.5 or Claude Sonnet 5.5.